When each chunk of a document needs a vector that reflects the whole document, and you don't want to add metadata by hand, Voyage AI's contextualized chunk embedding models fit. The newer one, tuned for general-purpose and multilingual retrieval quality, is `voyage-context-4`; the earlier one is `voyage-context-3`. Use `contextualized_embed()` for them, not `embed()`. Vector sizes of 256, 512, and 2048 are offered beside the default of 1024.